**Q: After my users sign in and move from our MDM profile to the Enterprise Admin Console, anything I leave blank in the console just falls back to the profile's value, correct?**

No, don't count on the profile as a fallback. Once a user signs in and moves a device from its MDM profile's configuration to the Enterprise Admin Console's configuration, Claude Desktop on third-party (3P) takes only a few keys from the profile. That holds even where the console leaves a setting unset: the app doesn't fill the gap from the profile unless the key is one of those few. If a profile setting should survive the move, check whether it's among the keys still taken from the profile, and otherwise set it in the console. The move requires Claude Desktop 2.37337.0 or later.